An observatory's control software exposes 270 separate commands for domes, mirrors and cameras. A staff engineer wants one night-shift assistant that can call all of them and also use a shell and read files.

On Claude Managed Agents (beta), a self-hosted sandbox worker can serve the tools of an internal MCP (Model Context Protocol) server as custom tools, but the agent's `tools` array holds at most 256 entries. Each wrapped tool is one entry. The built-in toolset, declared as `{"type": "agent_toolset_20260401"}`, is one more entry.

With the built-in toolset present, 255 slots remain for wrapped tools, so the observatory is 15 over. The engineer has to leave at least 15 commands undeclared. That fits a rule that applies to wrapped servers anyway: declare only the tools you intend the agent to use.